**Claude quit mid-thread in Slack and told me to start a new one. Why?**

If Claude Tag posted the following message, the channel's sharing changed under the thread:

> This channel is now shared across multiple workspaces, so this thread's earlier session can't continue here. Please @-mention me in a new thread.

The channel became shared after Claude's session in that thread had already started. That session is still bound to one workspace's configuration, so it can't carry on in front of every workspace that now sees the channel. Mention Claude in a new thread. A new thread starts under the channel's current sharing.